A staff engineer at a software company notices that a throwaway script and a change to the login system wait in the same review queue, and she wants a principled way to treat them differently. Anthropic's article "The path to an AI-native SDLC: where and how to start" (December 17, 2026) illustrates three risk tiers for a team's code, ordered from lower to higher risk. Exploration code, such as prototypes and throwaway scripts, needs people to review the output. Routine code, such as small, well-tested changes, needs people to review test results and findings. Critical code, such as payments and authentication, needs people to review every step, from spec to release. The article's reasoning is that if every change gets the same level of review, the bottleneck remains. Her script belongs in exploration, and the authentication change belongs in critical.